Used to package managers where "add" brings in a dependency, Henrike guesses at the Claude Code equivalent and types `claude plugin add <source>` in her terminal. The reply is `error: unknown command 'add'`.

Claude Code has no such command. What she should run depends on which of two things she wants. A marketplace is a catalog that Claude Code installs plugins from, and adding one uses this command:

```shell
claude plugin marketplace add <source>
```

Installing a single plugin from a marketplace uses a different one:

```shell
claude plugin install <plugin>@<marketplace>
```

Henrike had been given the address of her team's catalog, so she runs the first command with it. She then runs the second with the names of the plugin and the marketplace.